**Ubuntu 22.04, bubblewrap installed from apt, and `claude-science serve` says `/usr/bin/bwrap is too old`. What version does it want?**

It needs 0.8.0 or later. A `Sandbox unavailable:` message like that from the Claude Science desktop app on Linux means that the bubblewrap (the sandbox tool) at the named path is older than 0.8.0. Check it using that same path:

```bash
/usr/bin/bwrap --version
```

Then upgrade bubblewrap. Your release is the trouble here: Ubuntu 24.04's repositories carry a new enough version, and Ubuntu 22.04's don't. If you can't upgrade it, approve a newer copy of your own instead. Note that this desktop app has closed and Claude Science is now part of Claude.